**Review comments on a draft cheat sheet for Claude Code output styles**

The draft summarizes Claude Code's built-in output styles, which are session-wide instructions for Claude's role, tone and response format. Four lines need correcting.

> "Proactive: fewer permission prompts."

Incorrect. The permission mode decides which tool calls go through without asking, and switching to the Proactive style doesn't alter that mode. Users will see permission prompts just as they did beforehand. What Proactive reduces is Claude's questions about routine decisions.

> "Proactive's warning before destructive actions is a permission prompt."

Please separate the two. Before an action that deletes data or modifies a shared or production system, Proactive's instructions have Claude check with the user in the conversation. That check is an instruction Claude follows, distinct from permission prompts.

> "Concise: every response is short."

The exceptions are missing. The Concise style keeps full length in two cases. One is anything the user asks for, such as an explanation or more detail. The other is anything needed to act safely: error reports, failing test output, security warnings, and confirmations for destructive actions all keep their complete content.

> "Explanatory: writes long essays about each change."

The Explanatory style's explanations are short. Each sits in a block headed `★ Insight` and holds two or three points about the user's codebase or the code Claude wrote. Suggested wording: "Explanatory: adds short `Insight` blocks explaining the choices behind the code."